A developer runs the same coding agent in a dozen project folders, and her audit log mixes all the runs together. She has been passing folder names and run labels into her callbacks through global variables.

The Python Agent SDK (`claude-agent-sdk`) already supplies this information to hooks, the callback functions that run on events such as tool use or prompt submission. Every hook input type includes the fields of `BaseHookInput`, a `TypedDict`. Three string fields are always there: `session_id` identifies the current session, `transcript_path` is the path to the session transcript file, and `cwd` is the current working directory. Her callback can hand its input to one helper, whichever event fired:

```python
def log_context(hook_input):
    print(hook_input["session_id"], hook_input["cwd"], hook_input["transcript_path"])
```

All three keys are required, so direct indexing works and the global variables can go.